An entry with `source` set to `./plugins/my-plugin` depends on that directory being fetched along with the catalog. Claude Code doesn't get the directory when the user added the marketplace, the catalog that plugins are installed from, through an address such as `https://example.com/marketplace.json`. Only the single JSON file is downloaded in that case, with no follow-up requests for plugin files by relative path. This is the limitation of a URL-based marketplace.